**How do I make sure I'm reading the right install's CA fingerprint?**

*We have a mix: some installs of our Claude Enterprise MCP tunnel use Helm, others use Docker Compose. I'm collecting fingerprints for a compromise check and don't want to read the same one repeatedly.*

Aim the fingerprint command at one install at a time, using what identifies that install:

* **Helm:** use the install's own name and its own cluster context.
* **Docker Compose:** use the install's own deployment directory.

Repeat this for every install of the tunnel, including stopped ones and any that share a cluster or host. The result is your list of certificate authorities (CAs) in use, which an Owner compares with **Certificates** on the tunnel's page.